Claude Code is the coding agent that DoorDash co-founder and CTO Andy Fang said he tries to have write basically everything. Asked about his setup by Boris Cherny in Anthropic's Office Hours interview, Fang said he usually uses the terminal for coding and will sometimes experiment with the desktop app. He also said he had set himself a goal of not writing code manually.